Helm chart 3 for Claude Enterprise MCP tunnels must not be deployed over a research preview install that runs chart 2. The risk is specific for Argo CD and for applied `helm template` output: with either method, nothing prevents chart 3 from replacing the older install. Before deploying, check the install you are naming against the earlier versions to confirm that it isn't a research preview install of chart 2.